**Troubleshooting Workload Identity Federation: questions from a first setup**

Workload Identity Federation (WIF) lets the Anthropic SDK exchange an identity provider's JWT for an Anthropic token at `POST /v1/oauth/token`, as permitted by a federation rule.

*Why does the SDK say credentials are missing?*
No profile is active and a required variable is unset. Provide `ANTHROPIC_ORGANIZATION_ID`, `ANTHROPIC_FEDERATION_RULE_ID`, and one identity token variable (`ANTHROPIC_IDENTITY_TOKEN_FILE` or `ANTHROPIC_IDENTITY_TOKEN`). Configuring a profile is the alternative.

*Why is the SDK not federating although those variables are set?*
Look for `ANTHROPIC_AUTH_TOKEN` or `ANTHROPIC_API_KEY` in the environment. Either one wins precedence over federation and must be unset.

*I cleared the key with `ANTHROPIC_API_KEY=""`. Why does authentication fail with an empty credential?*
The variable is still exported, and empty values can take their precedence slot. Remove it:

```bash
unset ANTHROPIC_API_KEY
```

*The exchange now runs and returns `401 authentication_error`. The issuer URL looks correct. Can it still be the cause?*
It can, because the JWT `iss` claim and the registered `issuer_url` must be identical byte for byte, scheme and trailing slashes included. Extract the claim and compare:

```bash
jq -rR 'split(".")[1] | gsub("-";"+") | gsub("_";"/") | @base64d | fromjson | .iss' <<< "$JWT"
```

*The JWT verifies. What else produces the 401?*
Its claims may not satisfy the rule's `match` block, which lists the conditions an incoming token must meet. Decode the token and set each claim beside the rule. Letter case counts for `subject_prefix`, and `audience` passes only when `aud` contains an exactly matching element.